Since day one, Adaeze has read every customer email and approved every change to her tutoring marketplace. Her advisor tells her to let go, and she worries that this means stepping away from the company she started. Anthropic's Founder's Playbook, a guide to building an AI-native startup, draws the line differently.

The guide says startups are naturally founder-centric during the Idea and MVP (minimum viable product) stages, because the founder needs full situational awareness and tight feedback loops. Adaeze's habits suited that period. At the Launch stage, though, founders who still try to personally hold every thread become a bottleneck. The fix it describes is not removal: "The goal isn't to remove yourself from the company, but to build operational systems that free your attention for the decisions only a founder can make." Adaeze stays involved, and systems take over the work that doesn't require her.